"You" (or "Your") is a defined term in the Anthropic Terraform project's Individual Contributor License Agreement (CLA) v2.2. It means the copyright owner, or the legal entity authorized by the copyright owner, that is making the agreement with Anthropic, PBC. For legal entities, the one making a contribution is grouped with all other entities that control it, are controlled by it, or are under common control with it, and together they are considered a single Contributor.